When Terraform can delete a Claude Tag channel but can't set one up, attach a Bundle, or change any setting, that pattern matches a restricted compliance configuration, such as zero data retention. The usual advice to apply `enabled = false` ahead of a removal doesn't fit this situation: don't change `enabled` first, as the API removes the channel whether or not Claude is on. Claude Tag's API is in beta and is offered only to Claude Enterprise organizations.